After each transcript download, a food distributor's sync job overwrites its stored session record with the metadata that came along in the response. Emails and project IDs saved earlier keep disappearing.

The cause is the `session` envelope, the object that the Compliance API's remote session messages endpoint (Claude Enterprise only) embeds beside the paginated `data` array. On that endpoint, three envelope fields are always `null`, whatever the real values are:

* `user.email_address`
* `started_by_user`
* `claude_project_id`

The place to read them is the remote session list endpoint, `/v1/compliance/apps/sessions/remote`. The job should take those three values from the list entry with the same session `id` and skip them when it merges in the envelope. `scheduled_task_id` doesn't have this problem, since it holds the same value on both endpoints and can be read from either response.